**Q: Before I hardcode a backup model for refused Claude API calls, what should I read?**

Read Anthropic's "Fallback models" reference for Claude Platform. A fallback model is one that takes over a request after another model refuses it, and the reference settles two things about that handoff. The first is eligibility: which models can take over a refused request. The second is adjustment: what to change in the request when one of them does.

Check both before committing the model ID. The first answer tells you whether your candidate is among the models that can take over, and the second tells you how the request has to differ once it's addressed to that model.